During a payments outage, a support director at a hotel booking site is fielding questions from several sides. The CEO wants a summary, customers need a status message, and the engineers joining the call need to catch up. Writing each version by hand takes time she lacks.

The incident-communications skill in the Rootly plugin for Claude drafts these updates from Rootly incident evidence. It writes four kinds: responder updates, executive updates, customer updates, and incident commander handoff updates, which pass the incident to the next person leading the response. It is meant for stakeholder briefs and status-update drafts, so what she receives is a draft for each audience that she can review. Two slash commands in the plugin, `/announce` and `/brief`, are aliases for incident-communications and lead to the same skill.